How much is the organization using Claude, and what does that usage cost in total? Questions like these, typical of IT, FinOps, and platform teams, call for aggregated numbers. Anthropic offers two APIs that return them: the Claude Enterprise Analytics API and the Claude Code Analytics API. Budget a separate setup step, because these analytics APIs are provisioned separately from the Compliance API and authenticate with different keys.